Halfway through a sprint, Tomasz is fixing the payment code of a meal delivery app that uses Checkout.com. A request keeps failing, and every check means leaving his code for a browser tab, hunting for the right reference page and coming back.

The Checkout.com MCP, listed as a plugin in the Claude marketplace, covers this under the heading "FIND INFORMATION". The listing says that users can do four things directly from their code editor: search through the docs, browse API schemas, read integration guides, or troubleshoot issues.

For Tomasz, the failing request can be worked on where the code is. He can browse the API schemas to compare against what his app sends, read the relevant integration guide, and search the docs without switching away from the editor.